**My `spawn-runner` hook keeps failing under the Claude Code self-hosted orchestrator. Can metrics tell me whether it's timing out or something else?**

On Claude Code v2.1.341 or later, `claude_code_self_hosted_orchestrator_spawn_hook_failures_total{cause}` breaks the failures down. The `cause` label takes one of six values: `exit_code`, `timeout`, `signal`, `exec_error`, `session_refused`, or `setup_error`. A growing `timeout` series answers your question directly:

```
claude_code_self_hosted_orchestrator_spawn_hook_failures_total{cause="timeout"}
```

To see how long the hook takes, look at `claude_code_self_hosted_orchestrator_spawn_hook_duration_seconds`, a histogram of hook durations. The orchestrator that invokes the hook and serves both series is the optional autoscaling process that starts runners as sessions queue in a self-hosted environment, which is in public beta on Team and Enterprise plans.